**Q: We're thinking of using Anthropic's browser-use-demo as a template. I heard it includes components from Microsoft Playwright and has an attribution file for them. Is that true, and which file is it?**

It's true. The README for the Browser Automation Demo in the claude-quickstarts repository states in its Attribution section: "This software includes components from Microsoft Playwright." The details are in the demo's `NOTICE` file, which the README links to. Playwright is the browser automation layer of the demo, and all browser actions are implemented as methods in `browser.py` using Playwright's async API. The README's separate Credits list also names Playwright, alongside the Anthropic Claude API, Streamlit and NoVNC.